New hires on Noor's marketing team receive a long setup note: connect these tools to Claude, then collect these instruction files from various coworkers. People miss items, and no two setups match.

Plugins in Claude Cowork fit this problem. A plugin bundles skills (instruction files for repeatable tasks) with connectors (links to the systems where work lives), so teammates have what they need to get started. Noor has two requests available. She can ask Claude to find plugins for her role, or she can ask Claude to bundle her own connectors and skills into a custom plugin to share with the team. At a larger scale, plugins are also how an admin distributes the organization's standard set across roles.